**How to obtain the release archive for self-hosting Claude Managed Agents**

Running Claude Managed Agents on your own machine begins with a release archive, and there are two routes to it. When your Claude Console organization has already been granted access, the route is to log in to the Claude Console and select that organization. Otherwise, the people to contact are your Anthropic account team, who take requests both for self-hosted Claude Managed Agents itself and for the archive download.